For a brand defined by fonts, colors, and guidelines, a conversation with Claude is the best-suited way to capture it. Claude can work from Figma files, decks, logos, fonts, uploaded files, and connected apps. A request in the chat to build a design system from those materials starts the creation. This beta feature is on by default for Pro, Max, and Team plans, while Enterprise plans keep it off until an owner enables it.